**You can edit only one of the two OAuth metadata documents**

Suppose your team can change the MCP server's metadata but not the authorization server's. For OAuth through an MCP tunnel in Claude Enterprise, that rules out split metadata, the method that writes tunnel hostnames into the documents. It is also ruled out when clients on your network sign in by reading either document, when you'd rather not have tunnel hostnames there, or when the server puts its own issuer on the post-sign-in redirect (Keycloak does this). All of these cases call for the connector setting named Tunnel OAuth configuration.